**`ids[]` versus `page` and `limit`**

`ids[]`, the query parameter for requesting specific file IDs from the Claude Files API list endpoint, excludes the pagination parameters. A request that uses it cannot also carry `page`, the cursor parameter, or `limit`, the page-size parameter. There is also nothing to page through afterward: the response always consists of one page, and its `next_page` field is `null`.